Vision, coding, and computer use all saw step-change improvements in the model that Anthropic released on November 24, 2025. Its price was more accessible than that of earlier Opus models, and its intended uses were professional software engineering, advanced agents, and complex specialized tasks. That release was Claude Opus 4.5.